Reaching Claude's photo analysis from a locked iPhone involves replacing one of the controls at the bottom of the Lock Screen. On iOS 18 or later, a touch and hold brings up the customization screen, where the user taps "Customize" and picks the lock screen to change. The Remove button (minus sign) clears an existing control, and the Add button (plus sign) opens the controls gallery. Scrolling or searching there finds "Analyze Photo with Claude", the Claude for iOS control to select. Tapping "Done" saves the changes.